`zoom_events_exhibitors:read` is a classic OAuth scope for Zoom Events, described as "View exhibitor information for an event". As an app permission it has three associated APIs: Get an exhibitor, List exhibitors and List sponsor tiers. It appears in the classic scopes reference of the partner-built Zoom plugin, which lives in Anthropic's `anthropics/knowledge-work-plugins` repository and draws on Zoom's developer docs.